**Explaining lines that exceed the threshold**

Any P&L or balance-sheet line whose variance is over threshold calls for an explanation at month end, measured two ways: current versus prior period and current versus budget. Written explanations of this kind, called flux commentary, trace each driver back to underlying activity. The Month End Closer plugin in the Claude marketplace produces them with its `variance-commentary` skill.